Gordon has just won a new client who handed over a brokerage statement, and he wants those positions set up as a portfolio without retyping them. He is also wary of anything being saved before he has checked it.

The BlackRock Advisor Center plugin for Claude includes `guided-portfolio-builder`, a skill that builds, imports, modifies or clones portfolios. It is used for requests such as creating a portfolio from a statement, which is Gordon's case, or building one from tickers or weights. The skill carries a condition that answers his worry: it acts only after the advisor confirms both the holdings and the write action. Gordon therefore approves the list of positions and the act of writing them before the portfolio is created.